A dog-walking cooperative uses the Claude API to turn each walker's shorthand into a friendly end-of-walk note for the owner. The member who maintains the script was asked to find savings, spent an evening on it, and feels he has come back empty-handed.

His review may already be complete. A Claude API cost review gives each lever (a possible change such as prompt caching, batch processing or a different model) a savings ceiling, the most that it could take off the bill. A lever is shortlisted only when that ceiling would repay the paid API runs and the effort needed to validate it. When the whole bill is small, every lever can miss that bar and the honest shortlist is empty. He should report "nothing here is worth changing" plainly. That is a successful finding, and the review has not failed.